Daniel is building an internal inventory of his company's cloud resources. For every entry he records a storage region and a column saying whether that region can be changed later. He reaches an Anthropic workspace and needs both answers.

The Anthropic Terraform provider supplies the region through the `anthropic_beta_workspace` data source. Its `data_residency.workspace_geo` attribute is a read-only String giving the geographic region for workspace data storage. The only available value is "us". The attribute is immutable after creation, so Daniel can mark the region as fixed for the life of the workspace. This value is about where workspace data is stored; the inference geos are reported separately, in `allowed_inference_geos` and `default_inference_geo`.

```hcl
data "anthropic_beta_workspace" "inventory" {
  workspace_id = var.workspace_id
}

output "storage_region" {
  value = data.anthropic_beta_workspace.inventory.data_residency.workspace_geo
}
```